**Q: How do I leave the Accounting Email Listener from the claude-agent-sdk-demos email-agent running in the background instead of tying up my terminal?**

Use `nohup` or `screen`. With `nohup`, one command starts the Python listener in the background and sends its output to `listener.log`:

```bash
nohup python accounting_email_listener.py > listener.log 2>&1 &
```

With `screen`, you open a named terminal session, start the script inside it, and then detach:

```bash
screen -S email-listener
python accounting_email_listener.py
```

To detach from the `email-listener` session, press Ctrl+A and then D.